**Custom directories for plugin components in Claude Code: should I always spell them out in the manifest?**

No. For component paths in `plugin.json`, the plugin-structure skill's manifest reference (plugin-dev plugin, anthropics/claude-plugins-official) advises using the defaults when possible, which keeps configuration to a minimum. The default locations that Claude Code scans first are `./commands/`, `./agents/`, `./skills/`, `./hooks/hooks.json` and `./.mcp.json`.

Three more recommendations on paths come with that one. Organize logically, so that related components are grouped together. If you do use custom paths, document them and explain why the plugin has a non-standard layout. Also test path resolution by verifying on multiple systems that the paths work.